**Seat reassignment on Claude Enterprise**

Seat reassignment on a Claude Enterprise plan is meant for normal team changes, such as a user joining, leaving or changing roles. It isn't designed for rotating one seat among several active users. When an additional person needs access to Claude, the organization should assign that person their own seat.